**I'm signing requests by hand and put `bedrock` in the service field, since it's Claude on AWS. Right value?**

Not for Claude Platform on AWS. Its requests are signed with AWS SigV4, the AWS request-signing scheme, under the service name `aws-external-anthropic`. Amazon Bedrock is a different offering, operated by AWS, while Claude Platform on AWS is operated by Anthropic.

You can check the value against the endpoint, because the service name is the same string that starts the hostname: `https://aws-external-anthropic.{region}.api.aws/v1/...`. Take the label before the region in that URL and you have the service name to sign with.